**Worked example: reading the percentages reported for Intercom's Fin**

Anthropic's case study of Intercom gives several percentages for Fin, the Claude-powered AI support agent. Suppose a reader sees 51%, 86%, 65%, 87%, 99% and "80 or 90%" and wants to know what each one measures.

**Step 1: find the average.** The 51% figure is Fin's average resolution rate out of the box, before any customization or tuning.

**Step 2: find the upper figure.** Fin resolved *up to* 86% of a customer's support volume with human-quality, personalized responses. This is a high end, not a typical result.

**Step 3: set aside single-customer numbers.** Lightspeed, a large enterprise, reached resolution rates of up to 65% across global support operations with stable customer satisfaction scores. Its 99% is the share of conversations in which its AI system was involved; agents closed 31% more conversations daily, and training time and costs to serve fell. The 87% belongs to the software startup Synthesia and is a peak self-serve support rate. Within six months of implementation, Fin also resolved over 6,000 of Synthesia's conversations and saved over 1,300 hours.

**Step 4: mark the forecast.** Pedro Tabacof, Staff Machine Learning Scientist at Intercom, predicted that handling complex workflows autonomously would lift average resolution rates from 50% to potentially 80 or 90%.

**Step 5: recall what else Intercom measures.** Resolution rate is one of four things its model evaluation examines, alongside answer accuracy, customer satisfaction and response quality. Tabacof said every change, small or large, is rigorously tested against the production baseline, and each model has to prove consistent, high-quality responses at scale.